**First time running the preserved-thinking migration tools for the Claude API. Where would a model change show up in their output? I was grepping for MISMATCH.**

That search will not find the switch itself. `prefix_diff.py`, which compares pairs of requests, marks the pair where the `model` field changed with its own line and never reports that change as a MISMATCH:

```
model_switch=A->B
```

The probe counts thinking blocks dropped because the current model could not read them. It prints `model_drops=N` per turn and `model_drop_turns` per conversation. Both figures are kept apart from the prefix-break count, which covers edits to earlier conversation content. Read the model-drop figures as reasoning lost by routing and the prefix-break count as history your harness changed.